"If not this bucket, then where?" a product manager asks the developer of a furniture-assembly help bot, whose Claude workspace has to move off the company's old bucket.

The bucket is customer-owned storage for Enterprise Frontier Safeguards (EFS, in beta), holding the workspace's Sealed Safety Data. On the workspace's **Data retention** page in the Claude Console, the developer can pick from as many as three destinations:

- **Another bucket**, chosen under **Sealed Safety Data storage**. Talk to the Anthropic account team before selecting it.
- **The Anthropic managed card.** It takes the workspace off EFS, and it can turn Anthropic Human Review back on.
- **The Legacy ZDR card** (Legacy Zero Data Retention), which is a choice only if it's listed. It also takes the workspace off EFS.

The developer should tell the manager that both cards mean leaving EFS. Before any of these moves, respond to open Safety Cases and wait until they close.